Finance work lives in many places: a deal memo pulls from a model, the model pulls from data, and the data feeds back into a presentation. Anthropic says the whole chain, from researching across market data providers to updating the model and producing the deck, can now be finished in a single session with no tool switching or lost context. The capability behind this claim is Claude working across Excel and PowerPoint, which treats data retrieval, model updates and deliverables as one continuous task.